`otelHeadersHelper` is a credential key in Claude Code managed settings, and a managed source that delivers it claims the telemetry unit. That unit is the group of variables taken from one source together: `OTEL_EXPORTER_OTLP_*`, `OTEL_LOG_*`, `OTEL_LOGS_EXPORTER`, `ENABLE_BETA_TRACING_DETAILED` and `BETA_TRACING_ENDPOINT`. The claiming source supplies those variables only when it is the selected managed source, the one Claude Code picks by rank. When it isn't selected, it contributes none of them, and it still prevents lower-ranked sources from filling them in.